**Q: Paste a screenshot into Claude Code: which key? I switch between a Windows machine, WSL and other systems.**

The action is `chat:imagePaste`, which pastes an image from the clipboard. It belongs to Claude Code's `Chat` keybinding context, the main chat input area, and its default key depends on the platform:

- The general default is Ctrl+V.
- On Windows and on WSL, the shortcut is Alt+V.
- On WSL, both shortcuts are bound by default, so Ctrl+V and Alt+V each trigger the action.

To use another key, map it to `chat:imagePaste` in a `Chat` block of `~/.claude/keybindings.json`.